**Questions and answers: Enterprise Frontier Safeguards, PHI and HIPAA readiness**

These answers concern Enterprise Frontier Safeguards (EFS), in beta, on Claude Platform on AWS.

**Can protected health information (PHI) go to an EFS workspace?**
No. EFS is not a HIPAA-eligible service, so PHI must not be sent to any workspace that uses it.

**Does an existing Business Associate Agreement (BAA) change that?**
It doesn't. EFS falls outside the coverage of your BAA.

**Could PHI requests be sent to a particular model to keep them outside EFS?**
Not within the same workspace. EFS applies to all requests and all models in a workspace where it is turned on. Separate workspaces are the general way to limit EFS to part of your traffic, and the Default Workspace can't use it.

**Is a separate workspace the right place for PHI, then?**
PHI workloads need a stronger split. They belong in a separate organization that has HIPAA readiness turned on.

**What does HIPAA readiness require?**
It needs a BAA with Anthropic.

**Does signing that BAA affect EFS?**
Yes, depending on the platform. A BAA rules out EFS on two other platforms. On Claude Platform on AWS, a BAA on its own doesn't keep you from using EFS, although an organization with HIPAA readiness turned on can't get EFS.